A candidate TRES Finance rollup rule that matches 0 sub-transactions is marked DROP and must not be created. One with a config problem, for instance `minAmount` greater than `maxAmount`, or a `recipientIdentifier` on an INFLOW rule where `senderIdentifier` belongs, is marked FIX along with the exact change. A clean candidate receives PASS, with its exact counts of sub-transactions and parent transactions. An overlap earns only a note and never a DROP or FIX. This scheme, exactly one verdict per candidate, is Mode A (the pre-create gate) of `tres-rollup-review` in the TRES Finance plugin for Claude Code.